**The smallest valid request for a new Claude API Workspace**

A request that creates a Workspace can leave out `data_residency`, `display_color`, `external_key_id`, `inference_data_privacy`, `tags` and `user_profile_id`, since all six are optional. What the body cannot omit is a label for the Workspace, between 1 and 255 characters long, so an empty string is too short. That label goes in the string parameter `name` of the Claude API's beta Create Workspace endpoint, `POST /v1/organizations/workspaces`.

```json
{
  "name": "Support bot",
  "display_color": "#3366CC"
}
```